The readiness route of the Claude Tag gateway sample (anthropics/claude-tag-wif-gateway-sample), served as `GET /` or `POST /`, confirms only that the caller's token is valid and maps to a principal. It ignores the request body and forwards nothing to downstream services. It also reveals nothing that a caller could not already learn from the discovery route, `GET /list-services`. The route is not an unauthenticated health check, so a probe sent without a token receives 401.